**What's bundled in the Poptin plugin for Claude? Just a connector?**

It has a connector plus four skills. The "Email Marketing & Pop Ups - Poptin" plugin in the Claude marketplace includes a connector called Poptin, which connects to `mcp.popt.in`. The skills are:

- `analyze-poptin-performance`, for reviewing popup and email campaign results
- `manage-poptin-audiences`, for segments, contact properties and subscription topics
- `manage-poptin-email-campaigns`, for creating, sending and managing email campaigns
- `manage-poptin-popups`, for existing popups and embedded forms

One of the four skills covers performance review, and the other three each manage a separate part of Poptin.